To show analysts a prospect's holdings account by account, Claude for Financial Advisors (an Anthropic plugin) uses a five-column table: Holding, Shares/Units, Value, Cost Basis and Fees. Above each table sit the account type/registration, custodian/provider, statement/export date and restrictions. In-service withdrawal rules and vesting are the examples given for restrictions, with "none noted" as the alternative. This block, repeated per account, forms the Per-Account Line Items section of the prospect-intake skill's analyst handoff template.